`"status": "running"` marks a `tool_result` block as a running result, which an async tool loop on the Claude Messages API returns when it starts a slow call in the background. The block carries the call's `tool_use_id` and a short `content` message. A Python loop that has just started a package's tests can build it this way:

```python
{
    "type": "tool_result",
    "tool_use_id": tool_use_id,
    "content": f"Started the tests of {package}. They are still running.",
    "status": "running",
}
```